**How skill-creator keeps test runs clean and grades them**

Each test case should start without context carried over from another, so the skill-creator plugin for Claude Code gives every case its own subagent. While these isolated runs execute, token count and duration are recorded. Grading follows: every assertion is compared with the output and marked as a pass or a fail, together with the evidence for that verdict. The verdicts end up in `grading.json`.